**As far as I know, client libraries never retry 4xx responses. Is that true of the Claude SDK for PHP too?**

Not entirely. Three 4xx statuses are on the Anthropic PHP SDK's automatic retry list: 408 Request Timeout, 409 Conflict and 429 Too Many Requests. The list also includes 5xx server errors, connection errors and timeouts. By default, each of these is retried up to two times.

The status code is not always the deciding factor. When a Claude API response carries an `x-should-retry` header with the value `true` or `false`, the SDK obeys that header in place of the status. A 5xx response marked `x-should-retry: false` is therefore not retried, and a response marked `true` is retried even if its status is missing from the list.